The time check on a workload authorization grant, the short-lived JWT for agents in Claude Managed Agents (beta, by request), passes when the current time is between `nbf` and `exp`. With the claims below, that window runs from 1796745585 to 1796745645. A server that also checks `iat`, the signing time, should allow a few seconds of clock skew.

```json
{
  "iat": 1796745600,
  "nbf": 1796745585,
  "exp": 1796745645
}
```